One shared request template drives every Claude call at a ski resort, including the live assistant that answers lift and weather questions. The template sets `stream`, `speed` and `fallbacks`. Now the developer plans to reuse it in a Go job that rewrites 3,000 old help articles overnight at half price.

The overnight job fits the Message Batches API on Claude Platform (`POST /v1/messages/batches`), which processes Messages API requests asynchronously at 50% of standard prices. The template doesn't fit as it stands. A request inside a batch may not set `stream`, `speed` or `fallbacks`, and it may not set `max_tokens` to 0.

A separate, smaller builder for batch requests solves this in the Go SDK:

```go
params := anthropic.MessageBatchNewParamsRequestParams{
    Model:     "claude-opus-5-6",
    MaxTokens: 16000,
    Messages: []anthropic.MessageParam{
        anthropic.NewUserMessage(anthropic.NewTextBlock(articleText)),
    },
}
```

It omits the three settings and gives `MaxTokens` a nonzero value.